**What to have ready before using Claude through Foundation Models**

Server-side language models are supported by Apple's Foundation Models framework in iOS 27, macOS 27, visionOS 27 and watchOS 27, all in beta. An app that wants Claude through that framework must run on one of these releases and be built with the Xcode 27 beta. It also needs a way to authenticate. The Anthropic console issues an App Attest client ID, while an API key serves for development in the simulator. These are the prerequisites of Anthropic's Swift package `ClaudeForFoundationModels`, itself a beta whose APIs can still change ahead of general availability.